**I'm partway through a migration with Anthropic's single-agent-loop-kit and have to stop for the day. When a fresh session starts tomorrow, how does it know where to carry on?**

It reads the plan file made from the kit's `skill/templates/PLAN.md` template. Near the top, the Status section holds two checkboxes:

```
- [ ] Verdicts agreed with the person (end of step 0)
- [ ] Main eval agreed and baseline measured (end of step 1)
```

A new session picks up at the first of these boxes that is unticked. After the status boxes, it moves to the worklist, the plan's ordered list of changes, and picks up at the first unticked item there. If the verdicts are ticked but the baseline box is not, for example, the session resumes at agreeing the main eval and measuring the baseline.